**Q: Dependency audit time. What's the minimum SDK release per language where user profile calls work against Claude Models on Google Cloud (Anthropic managed)?**

Install the latest client if you can, because upgrading is the main fix for failing user profile calls on this Anthropic-operated platform. Anything older than these releases fails:

- Python: 2.3.0
- Go: 2.3.0
- Ruby: 2.3.0
- Java: 3.3.0
- PHP: 1.3.0
- TypeScript `@anthropic-ai/google-cloud-sdk`: 1.1.1
- C# `Anthropic.GoogleCloud`: 1.0.1

A service that has to stay on an earlier release has one other route: send its user profile calls to the organization-level base URL. With either approach you can create, retrieve, list and update profiles. The docs don't list delete on this platform.